AIKKA is the smartphone voice survey tool built by Pacific Community Ventures (PCV), a community lender. It transcribes spoken answers, and Claude Opus tags them for sentiment, emotion and theme. In AIKKA's early days, PCV's data scientist still reviewed nearly everything by hand. Anthropic's customer case study reports that over the year before it was written, confidence in Claude's tagging grew enough for the team to move to spot checks, which freed them for the analysis itself.